The developer of a meeting-room booking service wants office managers to create an account right inside Claude when they add its connector. That is sign-up from your connector, part of the Signing in with Claude beta: a dialog box in Claude offers **Continue with Claude**, and it stays off for a listing until the developer asks Anthropic to turn it on.

Her plan was to submit the connector for review in the Claude Console. Her Console organization, however, has HIPAA readiness among its data settings, and an organization with HIPAA readiness can't submit connectors in the Console. She contacts Anthropic support instead. The same route applies to organizations with other such settings, including zero data retention or a customer-managed encryption key.

Because this is prerelease software, its endpoints, parameters and behavior can change, and it might not be suitable for production use.